**Keeping an MCP tunnel certificate from lapsing again**

Renewing by hand leaves two tasks for a Claude Enterprise MCP tunnel: getting the new server certificate into use and repairing the daily renewal. Docker Compose installs copy the certificate to each added host, then check their renewal schedule. Helm installs restart pods that remain in `Init` by deleting them, then trace the cause through the logs of the renewal CronJob's failed Jobs and the egress policy rule called `cert-renew`.